**Two things a Linked billing back end must prove**

A back end that bills customers through Linked billing (beta) talks to two destinations, and each has its own setup. When it sends a request to Anthropic's authorization server, `auth.claude.com`, it must show that the request comes from your OAuth app; client authentication handles this. When it calls the Claude API, it must act as the operator service account, the account that bills linked customers; that account's own federation rule handles this. Client authentication and the federation rule are configured separately.